An administrator setting up a credential helper script for Claude Desktop on 3P (third-party) has one key for the script, one for the Windows script and one for the arguments. Arguments for the script belong in `inferenceCredentialHelperArgs`. The helper script for Windows has a key of its own, `inferenceCredentialHelperWindows`. The setting that the app calls simply "Helper script" is `inferenceCredentialHelper`. These are Connection settings among the product's managed-configuration keys, usable with Admin Console deployments too.